**An engineer puzzled by a size error on a small file**

Noor tries to attach a 1,350-page building code PDF to a Claude chat and sees "Uploaded file is too large." The file is only 45MB, well under the 500MB limit for chat uploads, so she compresses it and tries again with the same result.

The cause is page count. Claude doesn't accept PDFs longer than 1000 pages, and attempting to upload one produces exactly that error message. Compression leaves the number of pages unchanged.

The recommended approach for large documents is to divide them into smaller sections that stay within the limits. Noor could split the code into two PDFs of 675 pages each. At that length Claude reads text only; sections of 100 pages or fewer also get their charts and images analyzed.